A downloadable copy of Claude's memory comes as a .zip archive of Markdown files, obtainable on the web or in Claude Desktop. Several conditions hide the option: memory being turned off, data export being blocked, or, on Team and Enterprise plans, the organization's "Allow members to export their own data" setting not being on. Owners on those two plans don't see it at all. When it is visible, the download starts from the "Export" button beside Export memory in Settings > Your Claude.